**Trying task budgets after an upgrade**

Task budgets are in beta, and the Claude Opus 5.6 migration checklist presents them as something to try for agentic work. The suggestion is made to developers whose Messages API code starts on Claude Opus 4.8, Claude Opus 4.7, Claude Opus 4.6, Claude Opus 4.5 or Claude Opus 4.1. It doesn't appear in the lists for Claude Opus 5, Claude Opus 5.5, or Claude Sonnet 5, 5.5 and 5.6.